# How to prepare the skill commands for a single-agent-loop session

The `single-agent-loop` skill in Anthropic's `single-agent-loop-kit` repository turns subagents into skills and tools inside one main agent. Its steps pass certain jobs to six commands when those commands handle them better than the skill's own step files. Four begin with `/claude-api` (`build-eval`, `hillclimb`, `prompt-audit` and `cost-optimize`). The remaining two, `/skill-creator` and `/skill-doctor`, are about skills themselves, and this guide covers them.

**1. Install `/skill-creator`.** It ships as a plugin, which you install with this command:

```
/plugin install skill-creator@claude-plugins-official
```

**2. Use `/skill-creator` for authoring and review.** According to the single-agent-loop skill, it both writes skills and audits them.

**3. Use `/skill-doctor` for cost and usage.** The skill describes it as showing what each skill costs and how often that skill is used.

**4. Expect to be told about gaps.** Suppose you skipped the install and `/skill-creator` is missing when a step would hand off to it. The skill instructs Claude to say that the command is unavailable in the session and then to do that part by hand, working from the step file. The same rule applies to `/skill-doctor` and to each of the four `/claude-api` commands.

The step files sit in the skill's `steps/` folder, one per stage: `steps/03-fold.md` covers folding one subagent, for example, and `steps/05-upkeep.md` covers tidying the prompt, skills and ownership rules. Claude reads only the file for the step it is on.